What happens when the first Claude model refuses, and each backup model refuses too? The application gets the final refusal back, not an error. Before reaching that point, the SDK has resent the original request to one listed model after another, and it would have stopped as soon as any of them answered. This is how the client-side fallback middleware behaves in the Claude SDKs, where it is a beta feature.